One helper has to be retired from a veterinary clinic's scheduling agent, which delegates to three. The developer isn't sure how much of the configuration must be resent. In Claude Managed Agents (beta, header `managed-agents-2026-04-01`), an update that keeps the `multiagent_20261001` type changes only what it sends. Omitted settings and fields keep their stored values, so `workflows` and `advisor` can be left out. A `predefined_agents` list is treated as a whole: the list sent replaces the stored one, so it should name the two helpers that stay.

```json
{
  "multiagent": {
    "type": "multiagent_20261001",
    "subagents": {
      "type": "enabled",
      "predefined_agents": [
        {"type": "agent", "id": "agent_01J8XkN5uT3vHpLqRfWdY2"},
        {"type": "agent", "id": "agent_01HqR2k7vXbZ9mNpL3wYcT"}
      ]
    }
  }
}
```

Every object in the update needs its `type`, even when that value isn't changing. The type is unavailable on Amazon Bedrock.